Duplicate accounts keep appearing in a beekeeping hive-log app. After renewing a session, the backend looks the keeper up by email address, finds no match when that address has changed, and creates a fresh, empty account.

The app uses signing in with Claude, a Beta Service whose endpoints, parameters and behavior can change. The right lookup key is the `sub` claim, a stable identifier for the person's Claude account within one OAuth app. An ID token, the signed JWT that identifies the person, carries the same `sub` after a refresh as it did at sign-in.

Store `sub` on the account record at first login and match on it later, treating it as an opaque, case-sensitive string. A refresh returns an ID token when its scopes include `openid`, so keep `openid` among the refresh's scopes if you send a narrower `scope`.